**Briefing: customer data in the contract-review skill's SaaS example**

*Subject.* The file `flagged-summary-saas.md` is a reference example for the contract-review skill in Anthropic's Small Business plugin, found in the GitHub repository anthropics/knowledge-work-plugins. It presents sample output for an invented SaaS vendor subscription agreement that a small consulting firm is about to sign. Several of its findings concern who may use the firm's data and when the firm can reach it.

*Vendor use of data.* One clause reads: "Customer grants Vendor a non-exclusive, worldwide license to use, process, and analyze Customer Data to improve Vendor's products and services." The example gives this a yellow flag, meaning negotiate if possible, because the license can reach client project data and may conflict with the firm's client confidentiality obligations. Its suggested wording is: "...limited to aggregated, de-identified data and expressly excluding any Customer Data that identifies Customer's clients or projects."

*Loss of access.* A second yellow flag covers the vendor's right to terminate immediately on a material breach by the customer. The word "material" has no definition, the firm gets no opportunity to repair the breach, and it could lose access to its data mid-project. The recommended fix is written notice followed by a 15-day cure period.

*Key terms to note.* Billing is auto-charged monthly, and service suspends immediately if the credit card lapses. Data can be exported at any time and for 30 days post-termination, so the example advises planning the export before cancellation. The same list records California governing law, disputes in Santa Clara County courts, and a 99.5% monthly uptime service level agreement (SLA) whose credits are account credits, not cash.